The `close` override in a `BetaAbstractBrowserToolset20260801` subclass shuts down the browser behind Claude's browser toolset (beta in the Python and TypeScript SDKs), and its order matters. Call the base class's `close` first, so that no call is still using the browser when it closes. After that, close the backend, your own browser automation wrapper, if it isn't closed already.

```python
def close(self) -> None:
    super().close()
    if not self.backend.closed:
        self.backend.close()
```